Six tasks are each matched to one skill in a single Claude marketplace plugin. Choosing how to access Crossbeam data goes to `crossbeam-api-guide`, bringing a partner into a deal to `crossbeam-co-sell-copilot`, and building a prospect list to `crossbeam-ecosystem-prospecting`. Account briefs come from `ecosystem-informed-account-brief`, outbound emails from `ecosystem-informed-outreach-writer`, and account ranking from `ecosystem-powered-pipeline-prioritization`. Together these six make up the Crossbeam Skills plugin.